Shippo is a plugin for shipping packages, listed in the Claude marketplace at claude.com/marketplace/plugins/shippo. Its listing names six capabilities: multi-carrier rate shopping (comparing prices from several carriers), label generation, package tracking, address validation, customs declarations, and batch processing from CSV files. The listing's description opens with the line "Ship packages with Shippo."